Turkish Airlines appears in the Claude marketplace on claude.com, where its listing describes it as "The official Turkish Airlines MCP App." The tagline under the name reads "Search flights, plan trips, and manage bookings." A user who wants the app connected to Claude does so through the listing's "Add to Claude" button, which opens in a new tab.